**The resuming request: what it must contain**

A resuming request is the call that continues a paused turn in Resumable Messages (Claude API, beta). It repeats the earlier request, and only the fields that are allowed to change may differ. Two rules depend on what the turn has produced so far. A complete `tool_use` block, which is a tool call from Claude, goes back without a `tool_result`. If any response of the turn returned a `container`, the request includes that container ID as well.